# Troubleshooting: content seems to be missing from exported chat messages

These entries apply to the Claude Compliance API endpoint `GET /v1/compliance/apps/chats/{claude_chat_id}/messages` (Get chat messages).

**A tool's arguments stop partway.** A `tool_use` block records a tool call that the assistant requested. It gives the tool's `name`, an `id` such as `toolu_01AbC...`, and `input`, which is a JSON-encoded string. Inputs longer than `tool_use_input_max_chars` (default 10000) are shortened, and the block's `truncated` field becomes true. Repeat the request with `tool_use_input_max_chars=-1` to disable the limit. Any server-side maximum that the endpoint enforces still applies.

**A tool's output is cut short.** A `tool_result` block holds what the tool returned and points to its call through `tool_use_id`. Each text item is capped by `tool_result_max_chars`, also 10000 by default. Look at `truncated`, then pass -1 to request the full content, under the same server-side caveat.

**An image, link or file from a tool is absent.** The `content` of a `tool_result` carries text only. Generated files show up in the message's `generated_files` list, while other non-text items, including images and links, are omitted. Check `is_error` as well, which is true when the tool reported an error.

**The MCP server address looks shorter than expected.** `mcp_server_url` keeps only the scheme, host and path of the MCP server that provides the tool. Like `integration_name`, it is filled in when applicable and can be null.

**Assistant text appears to have a gap.** Read `thinking_redacted` on the `text` block. A true value means that content inside the assistant's internal-reasoning tags, or the tag markup itself, was removed during export. That removal never happens while the field is false, and human messages always have it false.